Async tools are a feature that Anthropic launched on December 9, 2026, in an announcement titled "Keep agents working while they wait for tools." At launch the feature was generally available in the Messages API. It was also offered in Claude Managed Agents, a product that was in public beta on that date. The feature lets Claude carry on with other parts of a task while a tool call is still running.